Read-only mode in Claude Tag blocks most manual edits to Claude Tag settings up front, so they never get made. It pairs well with Terraform-managed Slack channels and workspaces, where the next `terraform apply` would undo most changes made outside Terraform anyway. The mode stops most manual edits, not every one. Terraform manages these settings through the Claude Tag API, which is in beta and offered to Claude Enterprise organizations only.